For finding and looking up information, one Claude marketplace Connector lists a keyword search (`keyword_search`), a search of related objects (`search_related_objects`), a reader of object history (`read_object_history`) and a web search (`web_search`). These four tools sit in a longer list that also covers records, email, pages and charts. They belong to the Day AI Connector, which gives Claude direct access to customer data in the Day AI CRM (customer relationship management system).